A Rust team that runs Claude on AWS first has to know which service it uses, because Anthropic's beta Rust SDK treats the services separately. Claude Platform on AWS has its own client, found in `anthropic::platforms::aws` once the Cargo feature `aws` is on. Amazon Bedrock comes in two forms, `bedrock-mantle` (module `bedrock_mantle`) and `bedrock-runtime` (module `bedrock`), and a single Cargo feature serves the pair. For either Bedrock form, the feature to request is `bedrock`:

```bash
cargo add anthropic --features bedrock
```